**Q: How detailed is the P&L that Claude is supposed to produce under the initiating-coverage skill, and does it retype revenue into it?**

Step 4 (Build Income Statement) of Task 2 in the initiating-coverage skill, part of the equity-research plugin in Anthropic's financial-services repository, says: "Create full P&L with 40-50 line items". P&L means profit and loss statement, another name for the income statement.

Revenue is linked, not retyped. The template carries a link placeholder under each of its first two headings:

```
REVENUE
[Link to Revenue Model tab]

COST OF REVENUE
[Link to COGS breakdown]
```

Revenue therefore comes from the workbook's Revenue Model tab, and cost of revenue comes from the breakdown of COGS (cost of goods sold).